`deny_message` carries the typed explanation when a tool call is refused with a reason in `ant beta:sessions connect`, the `ant` CLI command that attaches a terminal to a Claude Managed Agents session. The reason is entered by choosing "No, and tell the agent why" at the "Allow tool call?" prompt. Any answer to that prompt, including a plain "Yes" or "No", makes the CLI send a `user.tool_confirmation` event.